**`user.groups` in Claude Code telemetry through the Claude apps gateway**

`user.groups` is the attribute that records a developer's groups in telemetry. Claude Code terminal sessions signed in through the Claude apps gateway place it in two spots: on the OTLP resource, and on each metric data point and event. When groups change during an open session, data points and events for usage after the session's next silent refresh show the new groups. The resource copy stays at the old groups until Claude Code is restarted, so queries should group by the data point or event attribute.